`RS256`, `RS384`, `RS512`, `ES256`, `ES384`, `ES512`, `PS256`, `PS384` and `PS512` are the nine algorithms that `auth.claude.com` allows on a client assertion, the JWT an identity provider signs for a Claude Platform OAuth (beta) app. Workload Identity Federation uses the identical list. Anything outside it is rejected, and that includes `none` as well as the HMAC family: `HS256`, `HS384` and `HS512`.